**How to change an ad account through the Toffu plugin for Claude**

Toffu, a marketing plugin on the Claude marketplace, separates proposing a change to an ad account from carrying it out. The steps below follow that order.

1. **Confirm that writes are enabled.** All writes are off until a workspace owner or admin turns on MCP write access in Toffu.

2. **Propose the change.** Use one of the `propose_*` tools, such as `propose_change`, `propose_create_campaign`, `propose_update_ad_set` or `propose_write`. The tool stores the change and returns a preview. Nothing reaches the ad account at this point.

3. **Review the preview.** The client, meaning the side that calls Toffu's tools, shows the preview to the user before going further.

4. **Apply the proposal.** The client calls `apply_change` or `apply_write`, each of which runs one stored proposal. This call is itself the confirmation, and Toffu's server runs nothing that it was not asked to apply. Budget limits held on the server side cover every apply.

5. **Revert if needed.** `undo_change` reverses a change that has been applied, provided it is used within 24 hours.

Suppose a marketer stores two proposals, a new campaign and an update to an ad set, and approves only the second after reading both previews. The client applies that one proposal. The campaign proposal is not run, because no apply call was made for it.